**Nano Banana 2: resolutions, cost formula and aspect ratios**

Nano Banana 2 offers four resolutions, according to the QuickDesign skill in anthropics/claude-plugins-community: `0.5K` (1.5× multiplier), `1K` (2×), `2K` (3×, the default) and `4K` (4×). The skill gives the cost as `2 (base) × multiplier × num`, where `num` is the number of images. The aspect ratios are `1:1`, `9:16`, `16:9` and `4:5`, and the choice should match the aspect of the downstream video. Live figures come from the QuickDesign CLI:

```bash
quickdesign cost nano-banana-2 -r 2K --num 1
quickdesign image models | jq '.data[] | select(.slug=="nano-banana-2")'
```